An investing chatbot validates each tool call before running it. One day Claude asks for `get_stock_price` without the required `ticker` parameter, and the developer's code drops the call and shows the user an apology.

With the Claude Messages API, the call can be corrected within the conversation. When your code finds an invalid tool call, such as one missing a required parameter, answer it with a `tool_result` block that states the error and sets `"is_error": true`. Claude can then try the call again with corrections.

```json
{
  "role": "user",
  "content": [
    {
      "type": "tool_result",
      "tool_use_id": "toolu_01A09q90qw90lq917835lq9",
      "content": "Missing required parameter: ticker",
      "is_error": true
    }
  ]
}
```

Here `tool_use_id` is the `id` from Claude's `tool_use` block, and the `content` text is written by the chatbot's validation code.